A cost estimate for Claude computer use that assumes 466–499 tokens of system prompt overhead and roughly 735 input tokens per tool definition is valid only for older tool versions. Applying it to `computer_toolset_20260801` gives the wrong result, since that toolset has separate overhead figures. The two versions the older numbers do cover are `computer_20250124`, on which the 735-token measurement was taken, and `computer_20251124`.